**Chat-level `updated_at`**

`updated_at` is the chat's last update timestamp, in date-time format, at the top level of the Compliance API's Get chat messages response (`GET /v1/compliance/apps/chats/{claude_chat_id}/messages`). It is updated when the chat receives a new message, when the chat is moved into or out of a project, and when the chat is deleted in claude.ai. Other edits are not guaranteed to change it. Renaming the chat is one such edit.